The default trigger of the `compact_20260112` edit is 150,000 input tokens. That edit enables threshold compaction (beta) in the Claude Messages API, where the server writes a summary of older context once the input reaches a threshold. A request that lists only the edit type, with no threshold of its own, gets this default. In the Python SDK, such a minimal configuration looks like this:

```python
context_management={"edits": [{"type": "compact_20260112"}]}
```